# Paying repeatedly for lost reasoning

Code that alters earlier content on each turn leaves `claude-opus-5-5` without the thinking from previous turns once invalid blocks are being discarded. The model can use extra output tokens to rebuild that reasoning, and because the loss happens every turn, so does the increase. Discarding blocks also invalidates the prompt cache starting at the first one dropped. These are the costs of the Claude API's beta option `prefix_mismatch_behavior: "drop_block"`, sent with the header `thinking-binding-controls-2026-08-01`. Evals on your real workload should come before any decision to rely on it.